**Q: Now that Claude Fable 5 is this capable, I assume careful prompts and skills are wasted effort. Correct?**

No. Anthropic's July 16, 2026 article on Claude Fable 5 in Claude Cowork says its earlier recommendations still matter: prompting best practices, providing context, and building skills, which capture repeatable processes such as weekly team updates, sales call prep or customer feedback analysis. Anthropic says Claude Fable 5 performs even better with these in place. The difference Anthropic describes is persistence. Claude Fable 5 applies your context, preferences and skills across an entire task, even one that takes days, whereas previous models may have lost track over long stretches and needed reminding.